The support tool for a flat-pack furniture brand already has well-tested code that formats customer messages before posting them to a live agent. Its developer is moving the first message into the creation call and wonders whether a second formatter is needed. It is not. In Claude Managed Agents (beta), events placed in `initial_events` when creating a session are handled exactly as if each had been posted to the send events endpoint immediately after creation. The per-event content rules are identical, so the existing formatter carries over.

The timing is also defined. Every seeded event is validated and persisted in list order, and receives a server-assigned ID, before the create response returns. To see those stored events, the tool lists the session's events, because the create response does not echo them.